`anthropic.BetaManagedAgentsUserMessageEventParams` represents a user message bound for a Claude Managed Agents session in the Go SDK (beta). A pointer to it fills the `OfUserMessage` variant of an event in `BetaSessionEventSendParams.Events`. Its `Content` field is a slice of `anthropic.BetaManagedAgentsUserMessageEventParamsContentUnion`, and a text element sets `OfText` to a pointer to `anthropic.BetaManagedAgentsTextBlockParam`, whose `Text` holds the words. The finished parameters are passed to `client.Beta.Sessions.Events.Send`.

```go
params := anthropic.BetaSessionEventSendParams{
    Events: []anthropic.BetaManagedAgentsEventParamsUnion{{
        OfUserMessage: &anthropic.BetaManagedAgentsUserMessageEventParams{
            Content: []anthropic.BetaManagedAgentsUserMessageEventParamsContentUnion{{
                OfText: &anthropic.BetaManagedAgentsTextBlockParam{Text: "Review the auth module"},
            }},
        },
    }},
}
_, err = client.Beta.Sessions.Events.Send(ctx, session.ID, params)
```